**Worked upgrade: moving an Enterprise Frontier Safeguards workspace from version 4 to version 5 models**

A support-software vendor, approved by Anthropic, offers Enterprise Frontier Safeguards (EFS) to its customers. The offering is in beta. It lets eligible customers use supported Claude models while the vendor or the customer holds the bucket for safety data, and one reason to offer it is customers who want models that require 30-day data retention.

The vendor runs `claude-sonnet-4-6` and `claude-opus-4-7` today and plans to adopt newer models.

**Step 1: confirm the current models.** The supported version 4 IDs are `claude-opus-4-5-20251101`, `claude-opus-4-6`, `claude-opus-4-7`, `claude-opus-4-8`, `claude-sonnet-4-6` and `claude-haiku-4-5-20251001`. Both of the vendor's models appear, so the starting point is sound.

**Step 2: pick targets.** Ten version 5 IDs are supported:

- Sonnet: `claude-sonnet-5`, `claude-sonnet-5-5`, `claude-sonnet-5-6`
- Opus: `claude-opus-5`, `claude-opus-5-5`, `claude-opus-5-6`
- Fable: `claude-fable-5`, `claude-fable-5-1`, `claude-fable-5-2`
- Haiku: `claude-haiku-5-5`

The vendor chooses `claude-sonnet-5-6` and `claude-opus-5-6`, both on the list.

**Step 3: check where EFS is switched on.** An engineer proposes testing the new models from a scratch workspace and assumes EFS will follow the model ID. The scope of EFS is the workspace: it applies to every request in a workspace that has it on. To exercise the new models under EFS, the tests need to run in such a workspace.

**Step 4: note the key.** A customer-managed key is optional. Where one is set, it encrypts the data of that workspace, so it too belongs to the workspace and not to a model.